Developers building a custom video session inside a native macOS desktop app, with native UI control, a tokenized join and media or device workflows suited to the desktop, have a dedicated skill in the Zoom plugin for Claude. That plugin is partner-built and published in the GitHub repository anthropics/knowledge-work-plugins. The skill covering the Zoom Video SDK on macOS is named `zoom-video-sdk-macos`.